Signing for an embedded Zoom meeting belongs on the server and not in the browser. An app built on the Zoom Meeting SDK should produce its signature server-side, using a credential that frontend code must never reveal. That credential is the SDK Secret, and the wording in the preflight runbook of the partner-built Zoom plugin (Anthropic's knowledge-work-plugins repository) is direct: "Never expose SDK Secret in browser code."